Product manuals in English, Japanese and Arabic, some packed with parts tables, all flow through an appliance maker's question-answering bot on the Claude API. Its developer measured one English manual on one model and reused that ratio for everything else, and the estimates keep missing.

One ratio cannot cover these inputs. Tokens are the pieces of text that Claude models process, and three things change how many a text becomes: the tokenizer of the model, the language, and the type of content. A Japanese manual or a parts table may therefore count differently from English prose, and a different model may count the same manual differently again.

Token counting gives the real number. The developer submits the request to Token counting along with the ID of the specific model that will serve it, and repeats the count for each model under consideration.